An AI learning partner, as Claude Academy's AI Fluency for Students course describes it, is an assistant such as Claude whose role the student defines through five requests. It should always start by understanding what the student is trying to learn, ask questions rather than give direct answers, check understanding before moving to new concepts, provide practice problems that build on what is being studied, and point out connections to things learned before.